OpenFDA and ADMET-AI are tools in ToolUniverse, the desktop extension for the Claude Desktop App, that Claude can use for chemical and molecular analysis. ADMET-AI provides drug property prediction models. The workflow queries FDA drug databases for approved medications, calculates molecular descriptors and properties, predicts pharmacokinetic profiles, analyzes structure-activity relationships and identifies potential drug repurposing opportunities. A sample prompt:

```
Using ToolUniverse's OpenFDA and ADMET-AI tools, analyze the molecular properties of FDA-approved drugs for hypertension, predict their ADMET profiles, and identify potential side effect patterns.
```